Hana, a freelance developer, built a Windows app with embedded Zoom meetings for a client. It runs on her laptop, but the client's office PC complains about a missing DLL, and the client owns several kinds of machines.

The Zoom plugin's deployment guide, in Anthropic's knowledge-work-plugins repository, says that a Windows app built on the Zoom Meeting SDK must distribute the appropriate Microsoft Visual C++ runtime libraries with it. Leaving them out is the listed cause of "Missing DLL" errors.

Which DLLs to ship, and where to put them, depends on the architecture. For x64, `bin/aomhost` is removed and the DLLs are copied beside the SDK DLLs. For x86 (32-bit), the DLLs go into both `bin` and `bin/aomhost`. For ARM64, `bin/aomhost` is removed and a shorter list of eight DLLs is copied. Hana follows the list for each architecture that she releases.